An auditor's integration may want plugin inventories, User management reads and Compliance API reads from a single key, with no ability to alter a Claude Enterprise organization's plugins. One scope matches that description. It opens every Plugins API `GET` endpoint, which includes downloading files from plugins in members' personal marketplaces, so the key sees more than organization-owned content. It stops short of marketplace validation and of every write. This read-only scope for security-audit integrations is `read:org_audit`.